A solo developer of a board-game rules helper spends an evening hunting for a storage switch. A friend at a larger company had to flip one before Claude Opus 5.6 would answer, so she expects to do the same.

Whether she must depends on her organization's arrangement. Claude Opus 5.6 is a Covered Model, one that requires 30-day data retention unless the organization qualifies to use it with zero data retention. A Claude API organization with standard data retention, like hers, already meets that requirement.

Her friend's company has a legacy zero data retention (Legacy ZDR) arrangement. For such an organization, the route is enabling 30-day retention on a particular workspace in the Claude Console. That workspace's requests to every model then fall under the setting, while the organization's other workspaces keep Legacy ZDR.